To use any feature of the Zoom Video SDK for Windows, code first reaches the singleton helper for it and then calls a method on that helper. Starting the camera shows the shape: `IZoomVideoSDKVideoHelper* videoHelper = sdk->getVideoHelper();` followed by `videoHelper->startVideo();`. A subscription begins with a user instead, for example `sdk->getSessionInfo()->getMyself()`, continues to `user->GetVideoCanvas()`, and ends with `canvas->subscribeWithView(hwnd, aspect, resolution)`. The partner-built Zoom plugin's singleton hierarchy guide names this the universal pattern and says every feature follows it.